An infrastructure engineer at a logistics firm tracks his organization's outside storage entries in a spreadsheet that keeps going stale. He would rather have a Python script register entries, look them up and edit them.

The Anthropic Python SDK covers this with the beta resource `client.beta.organization.external_storage`, which manages an organization's external storage.

```python
storage = client.beta.organization.external_storage
storage.create(**params)  # params: request fields
storage.retrieve(external_storage_id)
storage.update(external_storage_id, **params)
storage.list()
```

`create` sends POST /v1/organizations/external_storage. `retrieve` sends GET /v1/organizations/external_storage/{external_storage_id}, and `update` sends POST to that same ID path. All three return a `BetaExternalStorage`. To replace the spreadsheet, he calls `list(**params)`, which sends GET /v1/organizations/external_storage and returns `SyncPageCursor[BetaExternalStorage]`, a page type rather than a single object.